**Q: I don't use an AI coding agent. Can I still build an MCP App, or is the `create-mcp-app` skill required?**

The skill isn't required. MCP Apps, the interactive UI applications built on the Model Context Protocol, can be set up manually. That path is meant for developers who aren't using an AI coding agent, and for anyone who prefers to understand the setup process. You need Node.js 20 or higher.

Manual setup goes in this order:

1. Create the project structure, with server code separate from UI code.
2. Install the dependencies with npm.
3. Configure the project in `package.json`, `tsconfig.json` and `vite.config.ts`.
4. Implement the server and the UI.

An agent with the `create-mcp-app` skill is the fastest way to get a project, since it scaffolds the server, UI and configuration files for you.